**Q: We're building a minimal runner image for Claude Code self-hosted environments and plan to use `GIT_SSL_CAINFO`. What has to be in place?**

With Anthropic-managed git, where Anthropic serves the session's git, a runner on Claude Code v2.1.283 or later builds a per-session certificate file from the system CA bundle and your certificates. That needs two inputs.

The runner host needs a system CA bundle at one of these paths:

```
/etc/ssl/certs/ca-certificates.crt
/etc/pki/tls/certs/ca-bundle.crt
```

The file that `GIT_SSL_CAINFO` names must be readable by the runner's user, hold PEM `CERTIFICATE` blocks and be at most 1 MiB. When the runner can't build the per-session file, it logs a `[runner:warn]` line containing `did not build the certificate file` with the reason. Self-hosted environments are in public beta on Team and Enterprise plans.